Section 10.1.9, "Data Handling and Record Keeping", is part of the NIH/FDA protocol template for Phase 2 and 3 IND/IDE clinical trials, which the clinical-trial-protocol skill in Anthropic's anthropics/healthcare repository includes as an asset. IND stands for Investigational New Drug and IDE for Investigational Device Exemption. Under 10.1.9, each participating site will maintain appropriate medical and research records for the trial. Those records are kept in compliance with International Conference on Harmonisation Good Clinical Practice (ICH GCP) and with regulatory and institutional requirements for protecting the confidentiality of participants.